Authentication comes before joining in a Zoom Meeting SDK app on Windows, and initialization comes before both. The app first initializes the SDK and registers its event handlers, and next authenticates the SDK session or token. Only then does it join or start the meeting or webinar, using credentials suited to the user's role. Last, it handles in-meeting events and updates to network and media state. This is the lifecycle order in step 3 of the "Meeting SDK Windows 5-Minute Preflight Runbook" from the Zoom plugin for Claude.